The URL pattern `https://www.anthropic.com/claude-opus-4-N-system-card` describes five Claude system cards, Anthropic's detailed documents about its models. `N` is 1, 5, 6, 7 or 8, matching Claude Opus 4.1, 4.5, 4.6, 4.7 and 4.8. Every card in this set documents one model only. With `N` set to 7, for example, https://www.anthropic.com/claude-opus-4-7-system-card leads to the Claude Opus 4.7 System Card.